**My new admin key failed a "hello Claude" test. Is it broken?**

*An org admin handed me a key starting with `sk-ant-admin`. To check it, I sent a short prompt to the Messages API, and the call was refused.*

The key is likely fine, and the test was the wrong one. That prefix marks an Admin API key, which organization admins create in the Claude Console, and it doesn't work on the Messages API. Its purpose is Anthropic's Admin API under `https://api.anthropic.com/v1/organizations/*`, where it covers most endpoints. Try it against an organization endpoint such as `GET /v1/organizations/me`. Expect rejections from service accounts, federation issuers, federation rules and requests that create, change or delete a telemetry destination, since those need an `org:admin` OAuth token.